**Q: A teammate keeps saying "pixy" in our Zoom integration meetings and I've been too embarrassed to ask. What does it mean?**

Your teammate is saying PKCE. According to the `zoom-oauth` skill in the Zoom plugin for Claude (anthropics/knowledge-work-plugins), PKCE stands for Proof Key for Code Exchange, is defined in RFC 7636, and is pronounced "pixy". The skill recommends it for public clients, which are apps that can't keep secrets, such as mobile apps and SPAs. In Zoom's authorization code flow, the skill lists `code_challenge` as an optional parameter for PKCE on the authorize request, and says to add `code_verifier` when exchanging the code for a token.